Five kinds of tool feed the morning summary that Anthropic's legal plugin prepares for legal team members: email, calendar, chat, a contract lifecycle management (CLM) system and a customer relationship management (CRM) system. Only the ones that are connected get scanned for legal-relevant items. The aim is to cover everything a person on the legal team needs at the start of the day, and the command that runs it is `/brief daily`, a mode of the `/brief` skill in anthropics/knowledge-work-plugins.